**Roads Not Taken in MCP's SEP-2085**

SEP-2085, titled Governance Succession and Amendment Procedures, is a Final Process SEP of the Model Context Protocol (MCP), created on 2025-12-05. Its rationale records three designs that were weighed and set aside, and each one explains a feature of the adopted rules.

The first concerned succession, meaning how a departing Lead Maintainer is replaced. An open election was on the table, but it was turned down because it could prove disruptive and slow at exactly the moments when the project most needs leadership, its critical transitions.

The second concerned who may put forward changes to the governance structure. Giving that right to every maintainer was examined and dropped, since it could make governance unstable. SEP-2085 instead reserves proposals for Lead Maintainers, a choice meant to keep the rules steady while still letting them evolve.

The third concerned how long an amendment stays open for comment before the vote. A longer window, with 30 days given as an example, was judged excessive because MCP's Core Maintainers already meet on a regular bi-weekly schedule. The adopted minimum is five days, defended on two grounds: it leaves room for at least one meeting cycle, and it keeps decisions timely.

SEP-2085 is preserved as a historical record of the design as accepted; changes made after its finalization are not reflected in it.